**Q: I'm new to this and drafting our firm's application to partner with Anthropic. What do they actually look at when sizing up a fund?**

Anthropic names three factors that it weighs when evaluating venture capital firms for the Anthropic VC Partner Program. The first is fund performance and market traction. The second concerns the fund's AI investment strategy, specifically its maturity and scope. The third is how far portfolio companies have already adopted and integrated Claude. Treat these as a partial list: Anthropic says it considers multiple factors "including but not limited to" these three, so other considerations can enter the evaluation. Anthropic also reserves the right to modify these criteria.